The Euromonitor Passport connector for Claude answers market questions in natural language. Its answers are grounded in two things: Passport's proprietary data and Passport's expert analysis, both from Euromonitor International. The answers also come with traceable citations, meaning references that lead back to Passport, so that a user can verify every insight at its origin.